The `tools` argument of the beta tool runner is a list, so a single runner can hold more than one tool and will execute each when Claude calls it. This Anthropic Python SDK example passes two functions decorated with `@beta_tool`, one for weather and one for addition, along with a prompt that asks about both.

```python
runner = client.beta.messages.tool_runner(
    model="claude-opus-5-6",
    max_tokens=1024,
    tools=[get_weather, calculate_sum],
    messages=[
        {
            "role": "user",
            "content": "What's the weather like in Paris? Also, what's 15 + 27?",
        }
    ],
)
```